**I'm new to this and curious: can the Melon plugin in Claude pull up my own stuff, like my playlists, my likes and what I play most?**

It includes a group of tools for that. Six tools in the Melon plugin's Claude marketplace listing start with `mymusic_`, and they concern a user's personal music data:

- `mymusic_get_recent_content`
- `mymusic_get_playlists`
- `mymusic_get_most_listened_songs`
- `mymusic_get_liked_list`
- `mymusic_get_fan_artists_with_temperature`
- `mymusic_get_my_fan_artist_temperature_history`

The names `mymusic_get_playlists`, `mymusic_get_liked_list` and `mymusic_get_most_listened_songs` match the three things you asked about. The listing says the plugin lets you discover your listening habits, and also that the service is currently available in Korean only.